`model_fields_set` is an attribute of response models in the Anthropic Python SDK that shows whether a field was present in the API response. It matters because a documented field reads as `None` in two cases: the Claude API sent `null`, or it didn't return the field. A `None` field whose name is absent from `model_fields_set` was missing, and one whose name is present was null.

```python
from anthropic import Anthropic

client = Anthropic()

response = client.messages.create(
    model="claude-opus-5-6",
    max_tokens=1024,
    messages=[{"role": "user", "content": "Hello"}],
)
if response.stop_sequence is None:
    if "stop_sequence" not in response.model_fields_set:
        print("field was not in the response")
    else:
        print("field was null")
```